# Decision guide: where model requests go in a Claude Code self-hosted environment

Teams that run Claude Code cloud sessions in a self-hosted environment (public beta on Team and Enterprise plans, off by default) can choose where model inference happens. A runner is the program on your hosts that executes the sessions.

| | Anthropic API | Your own cloud account |
| :- | :- | :- |
| Status | Default | Alternative |
| Model requests go to | The endpoint that the control plane delivers to each session | Amazon Bedrock or Google Cloud's Agent Platform |
| Conversation reaches `api.anthropic.com` | Yes | Yes, in the session's event stream |

**Stay with the default** unless you want model requests in your own cloud account. Each session authenticates to the Anthropic API with an Anthropic-issued, session-scoped OAuth token.

**Choose Bedrock or Agent Platform** when model requests should go to your cloud account. The choice redirects those requests, but it doesn't keep the conversation away from Anthropic.

Several things hold under either option:

- Prompts, responses and tool results go to `api.anthropic.com`. Anthropic stores the session transcript so that the session can be resumed from another supported surface.
- Repository checkouts, build artifacts, secrets and the files a session creates or modifies remain on the machines you provision. An exception applies when sessions go through a self-hosted Agent Proxy, the credential-adding proxy you run in your network (public beta, needs Claude Tag): what Anthropic receives can then include secrets that the sessions send.
- Self-hosting relocates session execution and leaves the control plane with Anthropic. Session orchestration, queueing and the claude.ai interface keep running on Anthropic's infrastructure.